**Q: Could a component in the email agent demo have a button that actually does something, like accepting a meeting, or are these views read-only?**

They are interactive. In the UI State and Components Specification for the email agent in anthropics/claude-agent-sdk-demos, components (the React views that render stored UI state) can trigger actions with parameters. Each component's TypeScript props include an `onAction` callback that takes an action ID and a parameters object:

```typescript
interface ComponentProps<T = unknown> {
  state: T;
  onAction: (actionId: string, params: Record<string, unknown>) => void;
}
```

For backend operations, `ComponentContext` offers `triggerAction(templateId, params)`, which returns a `Promise<ActionResult>`. The meeting calendar example lists actions to accept an invite, decline an invite or propose a new time, which suits the button you describe.